A developer on a code-review bot sets up one Claude model to do the reviewing and a second one for it to consult. His first request from Go comes back with a 400 error. Looking again, he finds he put the two model names in each other's places.

He is using the advisor tool, a beta server-side tool on the Claude API, which assigns two roles. The executor is the top-level `Model` of the request. The advisor is the `Model` on the tool itself, `BetaAdvisorTool20260301Param` in the Go SDK. The advisor model must be >= the executor model, and the API answers an invalid pair with 400.

A working arrangement has `claude-sonnet-5-6` as the top-level model in `anthropic.BetaMessageNewParams` and `claude-opus-5-6` on the advisor tool. When an advisor request fails with 400, this ordering is worth checking.